Anthropic's system card at https://www.anthropic.com/claude-fable-5-mythos-5-system-card reports safety evaluations and deployment decisions, and it does so for two models at once: Claude Fable 5 and Claude Mythos 5. The two are the same model with the same specifications and pricing, but Claude Mythos 5 is available only to organizations verified through Anthropic's verification programs, such as the Cyber Verification Program. A reader interested in either name opens this one shared card.